**Slugs and IDs in the Sentry REST API**

Slugs, such as `acme` or `backend`, address organizations and projects in Sentry URLs. Issues, events, rules and members are addressed by numeric or hex ID instead. For endpoints that filter by project (`issues/`, `events/`, `stats_v2/`), the `project` parameter accepts either the numeric project ID or the slug per current docs. The sentry-api skill in Anthropic's claude-tag-plugins repository recommends passing the numeric ID for robustness across older self-hosted versions, and fetching it from:

```
GET /api/0/organizations/{org}/projects/
```